A language-tutoring app has two kinds of rules. One never changes: act as a patient Spanish tutor. The other shows up only when the learner passes a quiz: stop offering English translations. The developer wonders whether all of it has to live in one place.

Both places work together in the Claude Messages API. The top-level `system` field holds instructions for the entire conversation. A mid-conversation system message, a `role: "system"` entry in `messages`, is reserved for instructions that become relevant later, or that should be added without invalidating the cached prefix (the unchanged start of the request that prompt caching reuses). In Python:

```python
client = anthropic.Anthropic()

response = client.messages.create(
    model="claude-opus-5-6",
    max_tokens=1024,
    system="You are a patient Spanish tutor.",
    messages=[
        {"role": "user", "content": "Give me the next exercise."},
        {"role": "system", "content": "The learner passed level 2. Translations are now off."},
    ],
)
```